**Q: When would anyone really need the admin role for Claude on Google Cloud? The user role seems to do everything.**

Claude User does everything on workspace resources, and that's where it stops. In Claude Models on Google Cloud (Anthropic managed), a permission is checked either on a workspace or on the Anthropic organization. `roles/claude.admin` (display name Claude Admin) is the only predefined role with the organization-level set, for example `externalKeys.*` and `usageAnalytics.list`. Someone whose work needs one of those permissions gets Admin, because `roles/claude.user` lacks them. Admin is a superset: it contains everything in `roles/claude.user`, so a Claude Admin can also send messages, run batches, and upload files with that one role.